A developer at a veterinary clinic built an MCP server so that staff can ask Claude to schedule appointments. The receptionists now paste the clinic's vaccination guide into chats, and every morning they retype the same request for the day's bookings. The developer assumed an MCP server could only expose callable functions.

An MCP server can offer three kinds of things. Tools let Claude take actions and fetch data, such as scheduling an appointment. Resources are data, such as a document, which suits the vaccination guide. Prompts are saved messages, which suits the morning request. Claude Code and the Claude app support all three. An app built with the Claude API that connects through the MCP connector, a beta feature, can currently use only tools, so the developer should first check which apps will connect.